**Q: What does Claude check on a code change in cubic, and does it always propose improvements?**

Two cubic features cover this, as described in Anthropic's case study on the code review platform. In automated quality analysis, Claude runs comprehensive tests on code changes and checks for bugs and quality issues, while learning from codebase patterns and user feedback. In smart suggestions, Claude generates code improvement suggestions, and that feature carries a condition: the suggestions come when confidence levels are high. cubic chose Claude Sonnet 4 partly for its well-calibrated confidence assessment, meaning that its reported confidence tends to match how often it is correct.